A nightly job that Tomasz maintains runs Claude Code v2.1.309 on Amazon Bedrock with `--permission-prompts none`. Some tool calls are refused, and no deny rule that he can find explains them.

Claude Code's OpenTelemetry event `claude_code.safety_event` files such calls under the `category` value `"permission_mode"`. That value covers `dontAsk` mode, plan mode, and a prompt with no category (one whose check no `category` value names) in a session that can't show prompts, as with his flag. To learn which case applied, he reads `reason_code`, such as `"mode:dontAsk"`, and `reason_type`, such as `"mode"`.

The event exists only in v2.1.307 through v2.1.311. Sessions normally stop sending it at their next feature-flag refresh, but Bedrock sessions don't fetch feature flags and can keep sending it. On v2.1.312 or later, no setting turns it on, and Tomasz should use the `tool_decision` event.